A freelance marketing consultant who drafts client material in Notion is tired of rewriting AI output three times before it can be sent, and she wants to know why Notion added a particular model to its assistant. Sarah Sachs, AI Lead Engineer at Notion, gave the reasoning in Anthropic's Notion case study. She said Notion found that Opus 4.6 excels at interpreting what users actually want and produces shareable content on the first try, which is the consultant's concern. Sachs listed three further factors alongside that quality: the model's speed, its token efficiency and its "surprisingly low cost." Taken together, she said, these made it the first time Notion was making Opus available in Notion Agent. The assessment is Sachs's, made on Notion's behalf, and it concerns Opus 4.6 specifically.